The Shippo connector for Claude, which brings Shippo's multi-carrier shipping software to Claude, keeps read and write as separate tools. Its tool list includes both `shippo_read_execute_tool` and `shippo_write_execute_tool`. The Claude marketplace listing gives the consequence of this design: because the two are separate, state-changing actions can require approval. The wording is "can require," which presents approval as something the separation makes possible.